**I'm new to this and never know how hard to double-check what an AI tells me. Does Anthropic teach that anywhere?**

It does, in the Claude Academy tutorial "Can you trust what AI tells you?" The 5-minute video shows viewers how to set their own level of scrutiny for AI answers, meaning how closely you examine a reply before relying on it. The level is yours to choose because the video treats trust as a dial and not as an on-off switch. Its example is medical advice: a suggestion to eat more carrots passes without question, while surgery probably calls for a second opinion. You will also see the two ways that answers go wrong, hallucination and sycophancy.